**Four ways plugins can extend Claude Code, as listed in a Python SDK example**

Custom commands, agents, skills, and hooks are the four things that plugins can add to Claude Code, according to an example file in the GitHub repository `anthropics/claude-agent-sdk-python`. The list comes at the end of an instruction directing Claude to tell users that "plugins can be used to extend Claude Code with custom commands, agents, skills, and hooks." That instruction closes the Greet Command, which the demo plugin for the Claude Agent SDK for Python defines in `examples/plugins/demo-plugin/commands/greet.md`.